A ten-minute administrative chore leaves a trivia-night app's developer running every later terminal command with elevated rights. In Anthropic's `ant` command-line tool for the Claude API, `ant auth login --profile <name>` makes that profile (a saved login) the active one, so a privileged login needs cleanup.

Before logging in, he should list the profiles and note the one marked `*`, which is active. Afterwards he reactivates it:

```sh
ant profile list
ant auth login --profile admin --admin --base-url https://api.anthropic.com   # ant 1.39.0 or later
ant profile activate <profile>
```

If none was marked, or the privileged profile was, he activates another one from the list. Only when no other profile exists does he run `env -u ANTHROPIC_BASE_URL ant auth logout --all`, which removes every profile and credential so that the privileged one doesn't stay active.